Because threats evolve, Anthropic holds that security controls for AI agents have to advance along with them. For that reason it writes of its security tiers that they "provide a roadmap, not a finish line." There are three tiers, intended to suit organizations with different needs. An organization enters at Foundation and moves forward systematically as deployments grow in scale and risk goes up. This three-tier framework belongs to the guide "Zero Trust for AI Agents".